**Tool Use in the Claude 3 Model Family**

Tool use is the capability that lets Claude interact with external tools and APIs. Anthropic announced on May 30, 2024 that it was generally available across the entire Claude 3 model family. Developers could reach it in three places: the Anthropic Messages API, Amazon Bedrock, and Google Cloud's Vertex AI. Anthropic's stated case for the feature was that, with tools, Claude can perform tasks, manipulate data, and give responses that are more dynamic and more accurate.

The work is divided between the developer and the model. A developer first defines a toolset, meaning the group of tools that Claude may draw on, and then states a request in natural language. Claude selects the tool suited to the task and, when appropriate, executes the corresponding action. Selection and execution are thus described as two steps, and the second one carries a condition: it happens when it is appropriate.

Five kinds of work were named in the announcement as uses for the feature with Claude 3 models:

1. Extracting structured data from unstructured text.
2. Converting natural language requests into structured API calls.
3. Answering questions by searching databases or using web APIs.
4. Automating simple tasks through software APIs.
5. Orchestrating multiple fast Claude subagents for granular tasks.

The first two items turn loosely formed language into a structured result. The third and fourth have Claude reach outside systems, either to look up an answer or to carry out a task. In the fifth, several fast Claude subagents are coordinated, each handling a small piece of a larger job.